**I tried self-hosted Claude Managed Agents with the in-memory store and never set an API key for the server. I'm moving to Postgres now, so will it keep generating one for me?**

No. Generating a key is behavior of `store.backend: memory` only: when no key is set there, the server creates one, writes it to a file, and logs that file's path.

With `store.backend: postgres`, the server API key is required and has no default, so you supply it yourself. The setting is `server.api_key`, and because credentials stay out of the YAML settings file, you pass it as the environment variable `CMA_SERVER__API_KEY`. One exception applies: when `auth.refuse_server_api_key` is `true`, a `postgres` server doesn't need the key.